**Decision guide: choosing Claude models for work larger than one context window**

Work that exceeds one context window should be split into parts, each handled by its own session or its own subagent (a worker model called by an orchestrator model). The remaining choice is which models to use. Anthropic's internal defect-search benchmark gives these comparisons.

| Configuration | Compared with | Score | Cost |
| --- | --- | --- | --- |
| Claude Opus 5.5 with Claude Sonnet 5.5 subagents | One Claude Opus 5.5 session per part, default effort | About the same | About a third less |
| Claude Fable 5.2 as orchestrator | Claude Opus 5.5 as orchestrator | About the same | 19% more |
| Claude Fable 5.2 alone, `low` to `high` | Claude Opus 5.5 alone at `high` | 1.6 to 5.9 points higher | 1.5 to 2.4 times |
| Claude Fable 5.2 alone, `low` to `high` | The setup with Claude Sonnet 5.5 subagents | 3.2 to 7.5 points higher | 2.2 to 3.4 times |

**If spend matters most,** start with Claude Opus 5.5 over Claude Sonnet 5.5 subagents. Promoting Claude Fable 5.2 to orchestrator added cost on this benchmark without adding score.

**If score matters most,** test Claude Fable 5.2 with no subagents and pick an effort level that your budget allows.

**If you run Claude Fable 5.1 alone today,** test Claude Fable 5.2. It scored higher and cost less at all three effort levels: 3.6 points better for 32% less at `low`, 3.8 better for 37% less at `medium`, and 6.1 better for 21% less at `high`.

These figures use list prices from the time of measurement and will drift as models and prices change. How cleanly your tasks split, how long your transcripts run, and your escalation rate also move them, so confirm the choice on your own workload.